A manual refusal retry is code in your own application that resends a request to another model after the Claude API returns `stop_reason: "refusal"`. It is the right choice in two situations. The first is when the retry needs custom logic. The second is when the model has no server-side fallback, meaning a fallback handled on the server and not in your code. Claude Haiku 5.5 is a model in that second group.